Six numbers bound the size of an MCP tunnel rollout in Claude Enterprise. Ten applies to the whole organization and counts unarchived tunnels. The rest apply per tunnel: 100 for routes, 2 for certificate authority (CA) certificates that haven't been revoked, and 20 each for unrevoked connect tokens and unrevoked setup tokens. The last number is 4, the pods or hosts running the tunnel stack at once, although three is the most that you should actually run. Together, these figures are the tunnel maximums.